A developer is writing a plain HTTP client for a radio-station playlist writer that charges each station's Claude organization. She needs to know which JSON field to branch on when `/v1/messages` refuses a call.

The feature is linked billing, in beta under Claude Platform OAuth on the Claude API. Its refusals on `/v1/messages` look like this:

```json
{
  "type": "error",
  "error": {
    "type": "billing_error",
    "message": "...",
    "details": {
      "error_code": "linked_organization_spend_limit_reached"
    }
  }
}
```

The specific code sits in `error.details.error_code`, while `error.type` holds the error type and `error.message` the text. Her parser can't assume the code is always present: the linked billing `401` and `503` errors have none. For those two, the client matches on the HTTP status together with `error.type`.